`anthropic::http` is the log target for HTTP traffic in the Anthropic Rust SDK (the `anthropic` crate, public beta). At `info` it records retries. At `debug` it records each request and response together with its headers, and request header values are redacted except for a few safe ones. The crate logs through `tracing`, so nothing is printed until your program adds a subscriber or a `log` logger.